# Decision guide: change the terminal, or change Claude Code's keybindings?

When a key misbehaves in the Claude Code CLI, there are two places to look. Terminal configuration controls which signals the terminal sends to Claude Code. Keybindings control which keys Claude Code responds to. Claude Code needs no terminal configuration to run, so if nothing is misbehaving, leave both alone.

**Shift+Enter submits, and you use foot or Alacritty 0.16 or later.** Check the Claude Code version first. Terminals like these, which support the kitty keyboard protocol, insert a newline on Shift+Enter with no setup, but this requires Claude Code v2.1.269 or later.

**Shift+Enter submits in PyCharm, Android Studio, another JetBrains IDE, gnome-terminal, or Windows Terminal before 1.25.** Shift+Enter for a newline is not available in these. Press Ctrl+J, or type `\` and then Enter.

**Option-key shortcuts do nothing on macOS.** This is a terminal matter, because most macOS terminals don't send Option as a modifier by default. Enable the terminal's setting for it, usually labeled "Use Option as Meta Key".

**You want a different newline key.** This is a keybindings matter. In your Claude Code keybindings file, map the `chat:newline` action to the key you prefer.

**You want Enter to add a line and Shift+Enter to send.** Swap the behavior in the same keybindings file by mapping two actions:

| Action | Key after the swap |
| :- | :- |
| `chat:newline` | Enter |
| `chat:submit` | Shift+Enter |